# House rules for a coding agent that runs `ant apply`

These rules suit a repository where a coding agent edits Claude Managed Agents files and syncs them with `ant apply` from Anthropic's `ant` CLI (2.18.0 or later).

**List your files by name.** Pass `.` or a directory only when the user asks for the whole tree. A directory is walked to any depth, and look-alikes get applied: conda's `environment.yml`, Kubernetes `deployments/`, Claude Code plugin files, or anything in a cloned repository that its user never opened.

**Treat an exit after the plan as normal.** Your shell has no terminal, so the command prints the plan and stops. Only `--yes` makes it apply, and that flag is the user's approval. Show the dry run and wait for a go-ahead.

```sh
ant apply --dry-run -v agents/reviewer.md
```

**Read the whole plan.** It includes whatever `claude-lock.json` already tracks. If it would create or change something you didn't write, stop and ask.

**Never add `--force` or `--prune` on your own.** From 2.18.0, a deployment paused or unpaused since its last apply is refused, even when the server paused it after a failed run. `--force` gets past that, but each time the user must first check that nobody else changed their resources. `--prune` is destructive for vaults: it archives a removed vault and purges its secrets. The vault file only creates and renames the container, so it can't restore them.

**When asked to write CI,** run from the directory holding `claude-lock.json`. Use `ant apply --dry-run agents environments` for pull requests and `ant apply --yes agents environments` only for pushes to the default branch, where merging is the approval, and commit `claude-lock.json` after the apply.